**Asking Claude to forget, and `builtinToolPolicy`**

Asking Claude to forget something in a task or a chat lets it delete the memory note that holds the information, in Claude Desktop 20.12914.0 or later on third-party (3P) where sessions run on the device. A deleted note can't be restored. By default the app deletes it without asking for approval. Approval is requested only when the administrator sets both `Write` and `Edit` to `"ask"` in the `builtinToolPolicy` configuration key. In a scheduled task, Claude can't delete notes at all.